**Letting a client-side fallback recover when the fast retry errors**

To try a fallback model fast first and still get one more chance without `speed` after a 429 or 529 error, leave `speed` off the client-side fallback entry. The Claude SDK's refusal fallback middleware then makes that extra send once. Writing `"fast"` on the entry forfeits it, as such an entry remains fast only. The omission carries a risk of its own: on a model with no fast mode, the retry at `"fast"` returns a 400 error.